**Error `details` objects in the Claude Files API**

`FileNotDownloadableErrorDetails`, `StorageQuotaExceededErrorDetails` and `FileExpiredErrorDetails` are the types of the `details` object in Claude Files API errors. Each one holds an `error_code` field with the code of its own error:

```
FileNotDownloadableErrorDetails    error_code: "file_not_downloadable"
StorageQuotaExceededErrorDetails   error_code: "storage_quota_exceeded"
FileExpiredErrorDetails            error_code: "file_expired"
```

Every documented Files API error code has one matching type.